**Which Claude models can I use with `eager_input_streaming`?**

That tool field turns on fine-grained tool streaming, in which tool input reaches your client as it is generated, without server-side buffering or JSON validation. Twenty models support the feature, grouped here by family:

- **Fable:** `claude-fable-5-2`, `claude-fable-5-1`, `claude-fable-5`
- **Mythos:** `claude-mythos-5-2`, `claude-mythos-5-1`, `claude-mythos-5`, `claude-mythos-preview`
- **Opus:** `claude-opus-5-6`, `claude-opus-5-5`, `claude-opus-5`, `claude-opus-4-8`, `claude-opus-4-7`, `claude-opus-4-6`, `claude-opus-4-5-20251101`
- **Sonnet:** `claude-sonnet-5-6`, `claude-sonnet-5-5`, `claude-sonnet-5`, `claude-sonnet-4-6`
- **Haiku:** `claude-haiku-5-5`, `claude-haiku-4-5-20251001`

On any of them, set `eager_input_streaming` to `true` on each user-defined tool that needs it, and enable streaming on the request.